**The six steps of the Claude Cookbook LlamaIndex RAG pipeline**

The Claude Cookbook notebook "RAG pipeline with LlamaIndex" (Python, published March 1, 2024) organizes its basic retrieval-augmented generation (RAG) pipeline into six steps:

1. Set up the LLM and embedding model.
2. Download data.
3. Load data.
4. Index data.
5. Create a query engine.
6. Query.

Claude Opus 5.5 fills the LLM role in step one, alongside a Hugging Face embedding model. The last step puts a question to the indexed documents and prints the answer.